A volunteer who handles technology for a community garden network is helping staff get started with Claude. Midway through, it turns out that one of the places where the group stores its records is out of Claude's reach. He wonders whether to wait for Claude to sort it out.

Connecting that tool is the user's job in the Claude Academy tutorial "Claude for nonprofits in action: getting started." There, an operations lead asks Claude to learn where her organization keeps everything. Claude asks a few quick rounds of questions, and one tool remains that Claude can't reach yet. She connects it herself. Claude then saves the map of where things live to memory. Following that order, the volunteer should connect the unreachable tool during setup, after answering Claude's questions and before Claude saves the map.